**I'm fairly new to this and came across the name `MemberListResponse` while reading about the Claude Compliance API. Going by the name, I assumed it stands for a whole group. Have I got that right?**

Not quite. In the Claude Compliance API, `MemberListResponse` is an object that represents a group member, and Anthropic's API reference describes it as "Group member for compliance responses." It belongs to the List Compliance Group Members endpoint, which is called like this:

```
GET /v1/compliance/groups/{group_id}/members
```

The group appears in that request as `group_id`, the path parameter that identifies whose members are listed. `MemberListResponse`, documented under the heading Member List Response, describes a member of such a group rather than the group itself.